Python code that wants Claude to fetch a large page and keep only the relevant part does not declare code execution in `tools`, even though the filtering depends on it; the Messages API enables it automatically. What the request needs is a URL in the user message, a model with dynamic filtering support such as `claude-opus-5-6`, and a web fetch version from `web_fetch_20260209` onward, here `web_fetch_20260318`.

```python
import anthropic

client = anthropic.Anthropic()

response = client.messages.create(
    model="claude-opus-5-6",
    max_tokens=4096,
    messages=[
        {
            "role": "user",
            "content": "Read https://example.com/research-paper and summarize only its methods section.",
        }
    ],
    tools=[{"type": "web_fetch_20260318", "name": "web_fetch"}],
)
print(response)
```